A script that manages the people in a Claude Enterprise organization needs no key written into its code. Put the Admin API key in the environment, and the SDK or the `ant` command-line tool attaches it to each call. The same tools also fill in the version header, `anthropic-version`, which the Admin API expects on all requests. The environment variable to set for this is `ANTHROPIC_API_KEY`.